**Q: When is `workspace_id` required in the federation token exchange?**

It depends on how many workspaces the federation rule is enabled for. In Workload Identity Federation for the Claude API, every token is scoped to one workspace, determined like this:

| Rule is enabled for | Result |
|---|---|
| One workspace | The token is scoped to that workspace |
| More than one workspace | The request must set `workspace_id` to one of them |
| All workspaces | The request must set `workspace_id` to one of them |

In the last two cases, the exchange fails without a valid `workspace_id`. If you widen a single-workspace rule, update its clients to send the field. The exchange also fails when the service account isn't a member of the token's workspace.